A test engineer notices that the team's test suite may not even start on the newer runtime they are upgrading to. The modernize-brief command of the code-modernization plugin plans for this. An uplift, a same-stack version bump, is normally ordered leaf-first through the build graph, libraries before apps. The test harness, however, is a prerequisite and not a leaf.

If `DELTA_CATALOG.md`, the catalog of version deltas, shows that the test framework or runner does not support the target, migrating it is Phase 1 by itself. The command's examples are NUnit 2 or MSTest v1 on modern .NET, JUnit 4 without the vintage engine, and `nose` on Python 3.

This is one of three overrides to leaf-first ordering. The uplift command re-applies them at execution, and it and the brief must never disagree.